**`total_tokens` on `claude_code.subagent_completed`**

`total_tokens` is an attribute of the Claude Code OpenTelemetry event `claude_code.subagent_completed`. It gives the token footprint of the subagent's final API request: the input, cache creation, cache read, and output tokens of that one request. The number is roughly the subagent's context size at completion. It is not a sum across the run, so it leaves out the tokens of every earlier request the subagent made.